A cost estimate that assumes one tenth of the input price for cached tokens works for Claude Haiku 4.5 but overstates the bill on eight other models. Claude Opus 5.6, Claude Opus 5.5, Claude Sonnet 5.6 and Claude Sonnet 5.5 charge 5% of base input in place of 10%. Claude Fable 5.2, Claude Fable 5.1, Claude Mythos 5.2 and Claude Mythos 5.1 charge 2.5%. The item being priced here is the prompt caching read, and its rate has to be looked up per model.